**Keeping a connector away from users of Claude's Office add-ins**

To deny users a connector in Claude for Excel, PowerPoint, Word, or Outlook, remove access to its server. In a deployment configured through keys, that means omitting the server from `mcp_servers`; in one managed from the Enterprise Admin Console, it means withholding the server in the console. Hiding just the standing-approval button on the connector's approval card is not possible with any configuration key, including `disabled_features`. That button is "Always allow", for example "Always allow FactSet tools".